Hannah maintains a data pipeline repository and has written rules about who must sign off on which files. She committed them on a feature branch as `approvals.yml` inside a `config` folder, yet no pull request shows who still needs to approve.

Claude Approvals, the GitHub check that reports outstanding approvers, posts no check when its policy file isn't where it looks. The file belongs at `.claude/approvals.yml` in the repository's root, on the default branch, and it must contain this line:

```yaml
version: 1
```

Hannah needs to move the file to that path and merge it into the default branch. A pull request that was already open may still show no **Claude Approvals** check if nothing has happened on it since the policy file merged. In that case, pushing a commit to the pull request is the next step.